**`CLAUDE_CODE_DISABLE_NONESSENTIAL_TRAFFIC` in VS Code**

`CLAUDE_CODE_DISABLE_NONESSENTIAL_TRAFFIC` took on two effects in Claude Code for VS Code with version 2.1.336, released December 3, 2026. While the variable is set, voice dictation is unavailable. Cloud sessions can also be refused once a chat has started. A cloud session refused in this way can be opened on claude.ai/code.